**Question.** Plugin security scanning has been on for a week in our Claude Enterprise organization. Can I report that every custom Skill in claude.ai has now been scanned?

**Answer.** That report would overstate the coverage. Plugin security scanning, the Claude Enterprise setting for automated scans of custom Agent Skills, applies to Skills that members upload or edit in claude.ai or Claude Cowork after the setting is turned on. It doesn't apply to Skills that were already in your organization when you enabled it, so vet those with the manual review checklist.

Check your organization's configuration too. Scanning doesn't apply to organizations with certain data handling configurations, such as customer-managed encryption keys (CMEK), zero data retention (ZDR), or HIPAA readiness. Uploads through the Skills API (`/v1/skills`) aren't scanned either.